Race day at a sailing club produces a stream of questions about finishing times and handicaps. A volunteer has written two Python functions that look these up and wants Claude to call them. She is now sketching the glue: send a request, see whether Claude asked for a function, run it, send the answer back, go again.

The Claude SDK tool runner (beta) already contains that glue. She supplies the tool functions, and the SDK calls the API, detects tool use requests, executes the functions, feeds the results to Claude and repeats until Claude stops calling tools.

The runner is recommended over a manual loop and is the default for custom-tool agents on the Messages API. The exceptions are agents that need human-in-the-loop approval, custom logging, conditional execution or async tools (slow calls answered at once with `status: "running"`). Her two lookups need none of those.